**DigiCert Trusted Root G4** and **DigiCert Assured ID Root CA** are the root certificates to check before installing Claude Desktop on third-party (3P) on Windows devices where policy turns off automatic updates of root certificates. Each such device needs one of the two in the computer's (Local Machine) **Trusted Root Certification Authorities** store. On a device that has neither certificate, the installation fails with error `0x800B010A`.